**Orchestrating self-hosted sandbox sessions without calling the work queue by hand**

A developer running sessions in a self-hosted sandbox environment through the Claude API does not have to write the polling, acknowledgement and heartbeat calls. The SDKs and the CLI provide a pre-built environment worker that makes those requests automatically while orchestrating the sessions. The endpoints it uses appear in the beta Environments reference for documentation purposes only as far as direct use is concerned, under the names Poll for Work, Acknowledge Work and Record Heartbeat.